**Comparison: starting up before and after agentic coding**

Anthropic's Founder's Playbook describes how agentic coding tools such as Claude Code changed the risks of a startup's earliest phase, which it calls the Idea stage. The table summarizes its account.

| | Before agentic coding | With agentic coding |
|---|---|---|
| Getting a prototype | Until very recently, even a basic one typically took months | The distance between having an idea and having a product has drastically collapsed |
| Building something nobody wants | A figure the playbook cites: 42% of startups failed for this reason | The playbook predicts the rate will climb |
| Premature scaling | Always a startup killer | Easier to fall into unnoticed |

Cheap prototypes feed an error the playbook calls mistaking building for validating. A founder has an idea, builds at once, and takes the fact that a prototype exists as confirmation, without checking whether the hypothesis is true. First-time founders do this, and so do experienced ones.

Premature scaling means committing to a product path before validating that it deserves the commitment. The playbook's explanation for the higher risk is that a coding assistant shows equal enthusiasm for a flawed premise and a great idea, generating, testing, debugging and refactoring code in both cases. It therefore makes keeping sense-making ahead of building the stage's "prime directive".

For 2026, the playbook's stated requirement for startup success is the discipline of not building until the evidence justifies it. Research, customer discovery, competitive analysis and an honest evaluation of disconfirming evidence are to be done before Claude Code is asked for the first line of production code.